`DELETE /v1/sessions/{session_id}` is the Delete Session endpoint of the Claude API, part of the beta Managed Agents API. A call to it permanently deletes the session whose ID fills the `{session_id}` placeholder in the path. The response is a confirmation object whose `type` is `"session_deleted"`.

```bash
curl https://api.anthropic.com/v1/sessions/$SESSION_ID \
    -X DELETE \
    -H 'anthropic-version: 2026-10-21' \
    -H 'anthropic-beta: managed-agents-2026-04-01' \
    -H "Authorization: Bearer $ANTHROPIC_API_KEY"
```